**Finding the right rate table for a cost figure**

A billing system that consumes results from the Claude Agent SDK for TypeScript has to match each `costUSD` figure to the rate table that applies to it. Release 0.3.218 supplied the lookup keys for that job inside result messages. Every `modelUsage` entry gained two fields in that version, named `canonicalModel` and `provider`, and billing code downstream of the SDK can use them to select the correct table.